Critique, design system management, UX writing, accessibility audits, research synthesis and dev handoff make up six kinds of design work. One plugin in the Claude Marketplace on claude.com lists all six as the workflows it aims to speed up, and that plugin is called Design.